A network architect, Hye-jin, routes most cloud traffic through an in-house gateway that adds tracing headers. She set up Claude's path to AWS the same way. The keys are fresh and match each other, but AWS rejects each call with `SignatureDoesNotMatch`.

Her gateway is the likely cause. With a Claude Tag custom connector of the **AWS SigV4** credential type, Agent Proxy signs each outbound request with the stored credential, and AWS must receive the same request that was signed. A second proxy or gateway between Anthropic and AWS invalidates that signature if it adds, strips or reorders headers, or if it re-signs the request.

To fix this, Hye-jin points the connector's **Allowed websites** field directly at the AWS endpoint, for example `lambda.us-east-1.amazonaws.com`, so that nothing of her own sits between Anthropic and AWS. The other thing to check for this error is a mismatched access key ID and secret access key.